CA revocation on a Claude Enterprise MCP tunnel cuts off every install that still uses the revoked certificate authority (CA). Requests on those installs begin failing immediately. Two actions end the failure: an Owner (Owner or Primary Owner) can add the same CA again, or you can replace the CA on the affected install. Until one of those happens, the install stays unable to serve requests.